`deleted_at` and the 404 status are two different deletion signals in Anthropic's Compliance API. The `deleted_at` field applies to chats: when a user deletes a chat in claude.ai, the chat keeps its place in the list with that field populated, but its content is no longer available. The 404 applies to remote sessions, which are sessions in the cloud. Once deleted, a remote session drops out of the listing, and the messages endpoint returns 404 for it.